**Passing version, beta and workspace values when archiving a deployment**

A request that archives a deployment in the Claude Managed Agents beta can carry a version string, a list of beta values and a workspace ID string. All three travel as optional headers on `POST /v1/deployments/{deployment_id}/archive` in the Claude API. The version goes in `anthropic-version`, the workspace ID goes in `anthropic-workspace-id`, and the array of `AnthropicBeta` values goes in `anthropic-beta`.